**Q: I'm new to reading SEC filings and these documents are huge. Where are the actual financial statements, and which parts do I need for a three-statement model?**

In a 10-K, go to Item 8. In a 10-Q, the filing used for quarterly data, the financial statements are in Item 1. The SEC filings reference in Anthropic's 3-statement-model skill (model-builder plugin, anthropics/financial-services) lists four parts to extract from there. The Consolidated Statements of Operations serve as the income statement. The Consolidated Balance Sheets and the Consolidated Statements of Cash Flows are the other two statements. The Notes to Financial Statements supply the detail for the model's schedules.